**Q: My understanding is that commands in a CLAUDE.md should be written so they can be pasted and run as they stand. Is that what Anthropic's audit skill expects?**

Yes. The claude-md-improver skill, in the CLAUDE.md Management plugin of Anthropic's claude-plugins-official repository, advises that commands be actionable: "All documented commands should be copy-paste ready". The advice covers every command documented in CLAUDE.md, the project context file for Claude Code. The skill's sample update shows the style, adding these lines under a Quick Start heading:

```bash
npm install
npm run dev  # Start development server on port 3000
```

Actionability also carries a High weight in the skill's assessment checklist, which asks whether instructions are executable and not vague.